A `BetaRunnableTool` object has three members that the C# SDK's beta tool runner for the Claude API relies on. `Name` identifies the tool. `Definition` is a `BetaTool` carrying `Name`, `Description`, and an `InputSchema` made of `Properties` and `Required`. `Run` is the delegate that does the work: it takes `toolUse` and `cancellationToken` and pulls arguments out of `toolUse.Input`. In this example, `CallExternalWeatherService` is application code.

```csharp
var getWeatherTool = new BetaRunnableTool
{
    Name = "get_weather",
    Definition = new BetaTool
    {
        Name = "get_weather",
        Description = "Get the current weather in a given location.",
        InputSchema = new InputSchema
        {
            Properties = new Dictionary<string, JsonElement>
            {
                ["location"] = JsonSerializer.SerializeToElement(new { type = "string" }),
            },
            Required = ["location"],
        },
    },
    Run = async (toolUse, cancellationToken) =>
        await CallExternalWeatherService(toolUse.Input["location"].GetString()!, cancellationToken),
};
```